**Runbook: when someone who handled Claude Enterprise MCP tunnel tokens leaves**

A Claude Enterprise MCP tunnel links claude.ai to private Model Context Protocol (MCP) servers, and several people touch its tokens. An Owner (Owner or Primary Owner role) creates the tunnel and its tokens under **Organization settings > Tunnels**. The infrastructure team uses those tokens to run the tunnel stack, a few containers from Anthropic's published images, before the Owner adds a connector under **Organization settings > Connectors**.

A departure does not invalidate anything. A token keeps working after the person who created it or deployed it has left the organization, so the cleanup is yours to do.

1. List what the person handled. The tunnel credentials are the connect token, the setup token, the certificate authority (CA) and the proxy's server certificate.
2. Replace each connect token that they handled. This is the token with which `tunnel-client` opens its outbound connections to Anthropic.
3. Ask an Owner to revoke a setup token that they handled.
4. After the revocation, check the CAs on the tunnel.

The last step follows from what a setup token does. The `setup` component creates the server certificate for the proxy and the CA that signs it, and it uses the setup token to add that CA to the tunnel so that Anthropic can verify the certificate. Scheduled runs renew the certificate later on.

While the credentials are under review, record the expiry dates of the tokens and certificates, which should be tracked whether or not anyone leaves.